**Design note: where review happens in plan mode and auto mode**

Claude Academy's AI-native SDLC playbook uses two Claude Code modes, and each places the engineer's attention at a different point.

*Plan mode* covers the time before code exists. Claude may read the codebase, but it is unable to edit files until the engineer accepts the plan. Design review therefore comes first by construction, while a change of direction costs only an edit to a document. The plan and its revisions are logged together with who accepted it. Approval depends on risk: the engineer signs off routine changes, and whatever the organization classes as higher risk goes to a tech lead or architect.

*Auto mode* changes what happens after approval. The engineer still iterates on the plan and approves it, and Claude then applies each change with no per-edit prompt. The engineer stops watching individual edits and instead reviews artifacts after longer autonomous sessions. Combined with worktrees, auto mode lets individuals and the team work in parallel.

Auto mode as a default is conditional. It becomes the default as four guardrails mature:

- a tuned `CLAUDE.md`
- skills that encode policy
- hooks that block unsafe actions
- a test suite that Claude can run

It is then the default for routine work, which the playbook describes as a change with a tight `spec.md`, a small blast radius, and code that the tests already cover.